A `cannot find symbol` compiler error awaits Java code that tries to set a context editing trigger with `.inputTokensTrigger(N)` on the edit's builder, since the Anthropic Java SDK defines no such method there. Context editing is a beta Claude API feature, reached through `client.beta().messages()`, and its trigger is a separate object. Construct that object first, then pass it into the edit's builder. Its class is `BetaInputTokensTrigger`, and `javap` on the trigger and edit classes reveals the setters to call.